A redesigned Claude Code project, introduced in beta by Anthropic on September 17, 2026, lets the user describe what needs to get done while Claude manages the work. Claude scopes the request, delegates the work, coordinates parallel threads (the working units of a project), reviews their outputs and assembles the finished result. Steering is possible throughout, even from a phone, and the project keeps working after the user steps away from the computer.